**Terse on Monday, chatty on Tuesday**

Sam edits his project instructions back and forth: "be brief" when fixing bugs, "explain everything" when learning an unfamiliar module. The build commands in the same file never change.

He is mixing two Claude Code features. CLAUDE.md holds facts and rules about the project and is always loaded. An output style holds a role, tone and response format. One style is active at a time, and it can be switched whenever he wants.

The test is what an instruction is about. If it's true of the project whatever the style, like build commands or conventions, it goes in CLAUDE.md. If it concerns the response itself and he might want it off again, such as length, format, how much Claude explains, or a different role like a writing assistant, it belongs in an output style. Sam moves his brevity and explanation preferences to styles and switches between them.